Sparse matrix errors in scvi-tools come from an incompatible format, according to the data preparation reference of the scvi-tools skill in Anthropic's Bio-Research plugin. The solution it gives is to convert the main matrix of the AnnData object, `adata.X`, by calling `toarray()` on it and assigning the result back.

```python
adata.X = adata.X.toarray()
```

The same reference lists sparse format as acceptable for raw integer counts in general.